**Q: I set `disableBundledSkills` to true in Claude Code, yet I can still type `/doctor`. I assumed it would disappear. Did my setting fail to load?**

What you see is expected behavior. This setting removes Claude Code's bundled skills and bundled workflows:

```json
{
  "disableBundledSkills": true
}
```

`/doctor`, however, is handled like the built-in commands such as `/init`, which remain typable when the setting is on. Being able to type `/doctor` therefore tells you nothing about whether the setting loaded. Hiding `/doctor` has its own control: set `DISABLE_DOCTOR_COMMAND` instead of relying on `disableBundledSkills`.